Marcus runs infrastructure for a small sales team. He wants working code for a meeting bot with no window, one he can run in a container, and he would rather clone something than assemble it from snippets.

The Zoom plugin's Linux Meeting SDK guide points to two sample repositories in Zoom's GitHub organization. The first, `zoom/meetingsdk-headless-linux-sample`, is the official headless bot with Docker, where headless means joining meetings without a UI. It fits Marcus's goal and is at https://github.com/zoom/meetingsdk-headless-linux-sample.

The second, `zoom/meetingsdk-linux-raw-recording-sample`, is for raw audio/video access. If the team later wants the bot to work with the meeting's audio and video streams, Marcus would look at https://github.com/zoom/meetingsdk-linux-raw-recording-sample.